A product designer at a translation agency is sketching a control that lets staff choose how hard Claude works on a job. She asks the developer which settings to show and how to hide any that a model lacks.

He points to the `EffortCapability` object in the Claude Models API, which gives effort (reasoning_effort) capability details. It has a `supported` boolean plus one field per effort level: `low`, `medium`, `high`, `xhigh` and `max`. Each level is a `CapabilitySupport` object, whose `supported` boolean says whether the model supports that level.

One field needs extra care. `xhigh` can be null as well as a `CapabilitySupport` object, while `low`, `medium`, `high` and `max` are always `CapabilitySupport` objects. The developer shows a level only when its `supported` value is true, and he checks `xhigh` for null before reading it.